**Our base pod template mounts an identity token. Fine to reuse for customer agents?**

*It's the standard template for all our workloads, and the metadata endpoint is reachable too.*

Change both for these pods. A sandbox where an agent works for a Linked billing customer (Claude Platform OAuth, in beta) should have no mounted identity token and no access to a cloud metadata server.

The concern is a JWT. If code in the sandbox obtained one that matches your app's client authentication, or one of your federation rules, it could authenticate as your app or as one of your service accounts. The reason for handing the sandbox a customer's access token is that a bug or leak there can bill only that customer, and withholding both sources keeps such a JWT out of reach.